While reading logged fetch results, Camille noticed an extra object on a few of them and not on the rest. She opened a ticket to write handling code for it, unsure whether her app had to do something with it.

The object is `artifactRead`, an optional field of `WebFetchOutput`, which the `WebFetch` tool returns in the TypeScript Agent SDK. It is Claude Code's own record of an artifact read, and it appears only when Claude fetched an artifact that the session can publish to. That condition explains why her other fetches lack it.

Claude Code itself is the consumer: it reads the record back when a session resumes, so that a later publish builds on the right version of the artifact. Application code doesn't need to act on `artifactRead`, and Camille can close the ticket without adding any handler.